**Every workflow is called "custom"**

Jonas wrote several multi-agent routines for his data team and wants to compare the model requests of each. In his trace backend they all carry the same label, `custom`, so he has been telling them apart by time of day.

In Claude Code tracing (beta), the `claude_code.llm_request` span for an API request has two workflow attributes. `workflow.run_id` identifies the Workflow tool run that spawned the agent and is prefixed `wf_`. It is absent for agents that a workflow didn't spawn. `workflow.name` gives the workflow's name, but Claude Code replaces user-authored names with `custom` unless `OTEL_LOG_TOOL_DETAILS` is set.

Jonas can already separate individual runs with `workflow.run_id`. To see his own names, he adds this to his tracing variables:

```bash
export OTEL_LOG_TOOL_DETAILS=1
```

That variable also makes spans include tool input details.